Leila's team of twelve all have write access to a repository, and her current safeguard is asking colleagues in chat not to touch the release workflow. GitHub environments give her enforceable controls for the token that publishes to the MCP Registry (in preview). Three measures are recommended, each stronger than the one before.

First, she stores the token as an Environment secret, not as a repository or organization secret; only a job that declares `environment:` can read it. Second, she adds a deployment branch rule limiting the environment to the default branch and/or release tags, and protects that branch with required pull request reviews, so only reviewed, maintainer-approved code reaches the token. Third, and strongest, she adds a required reviewer to the environment. Every publish then pauses until a human explicitly approves it.